**Q: My travel-booking bot on Claude Fable 5.2 should only see the payment tool once an itinerary is confirmed. I rebuild the `tools` array each turn. Fine?**

No. Editing `tools` mid-conversation fails the prefix check, which tests whether `system`, `tools` or earlier messages changed before a thinking block, and Claude Fable 5.2 returns a 400 error. Use mid-conversation tool changes (beta): add or remove tools in a `role: "system"` message, so `tools` stays fixed and the history stays append-only.

Send the `inline-tools-2026-09-15` beta header on the Claude API, Claude Platform on AWS, Claude Models on Google Cloud (Anthropic managed), and Microsoft Foundry. The `mid-conversation-tool-changes-2026-07-01` header works for changes that name a tool by reference, on the platforms that support it.